The request came back refused, with a `message` saying that the workspace can't move to the company's own storage. A developer at a camping gear rental site had tried to link an Amazon S3 bucket to an older Claude workspace on Legacy Zero Data Retention (ZDR).

The attempt was reasonable. Attaching a customer-owned bucket through the Admin API moves a Legacy ZDR workspace to Enterprise Frontier Safeguards (EFS, in beta). When the request fails with that particular `message`, the way forward is to create a workspace with the bucket already attached.

A related rule applies in the Claude Console on Claude Platform on AWS. There, an organization with a Legacy ZDR arrangement uses a new workspace, and selects the **Enterprise Frontier Safeguards** card and the bucket while creating it.